**The second upload came back exactly like the first**

An unchanged outcome marks the end of uploading with Claude Platform's Plugins API. Suppose identical plugin files are scanned again and the content scan is once more `errored` with a matching `reason`: those files should not be uploaded again. The same holds when two versions in succession read `unknown` and no edit to the files is called for. It also holds in release pipeline setup, when the newly uploaded version repeats the blocking result and no further edits remain. Each of these cases is resolved by contacting support.